An online seller of hiking boots keeps typing the same replies: how long shipping takes, whether worn boots can be returned, which models come in wide sizes. He wants his automated sales agent to know these answers.

The MyChatBot connector teaches the agent in two ways. First, he tells Claude his shipping rules and returns policy, and Claude writes the FAQ that the MyChatBot agent quotes from when customers ask. Second, he points the connector at his product feed, and it imports the whole catalog. The imported catalog is indexed and searchable, and it can be filtered by the attributes customers actually ask about. Policy questions are then covered by the FAQ, and product questions by the catalog.